**I just got a Claude for Government account and found an account area on the web. Is this where I change settings for my team? I'm nervous about breaking something for my coworkers.**

You won't break anything for them there. The Account portal in the Claude for Government web portal is a personal area, and nothing you do in it affects any other user. Anyone with a Claude for Government account can use it to check three things about themselves: their account details, their usage limits, and their active sessions, meaning the browsers and Claude applications where they are signed in. Managing other people is not part of the Account portal, so team administration does not happen on those pages.